A finance analyst added up seven daily counts of people using the GitHub connector in Claude and got a weekly total larger than the engineering department. Anyone active on several days was counted several times.

Rollup mode on the Claude API's beta Get Connector Usage endpoint (`GET /v1/organizations/analytics/connectors`) avoids this. Sending `starting_date` aggregates the whole range: addable counters are summed across days, and a distinct count is never summed where summing could double-count. Depending on the field, the range value is recomputed exactly over the window, approximate with typical error under 2%, null, or an exact per-day sum for creation-event counts, whose daily values cannot overlap. Each field's description says which applies. The field he needs, `distinct_user_count`, is recomputed as an exact distinct count over the window. The endpoint requires Claude Enterprise and a `read:analytics` key.